An engineering lead facing a sweep across a very large repository asks whether Claude Code's helpers can hand work to helpers of their own, and whether she must design every piece of that arrangement herself.

Claude Code's subagents, isolated assistants that run in their own context windows, can nest up to five levels deep. For bigger jobs, dynamic workflows orchestrate tens to hundreds of background agents without requiring the user to specify each detail of the subagent architecture. The orchestration plan and the intermediate results live in script variables rather than in Claude's context window. Anthropic's June 18, 2026 article "Steering Claude Code" said this arrangement "enables scale without losing instructional fidelity." She can therefore run that many agents without the plan and partial results filling the context window.